# Advice column: "Is the newest web search version always the one to use?"

**A reader writes:** Claude's web search tool works on every model, so I planned to put `web_search_20260318` in all of our deployments. Is there a catch?

**Reply:** There are two, and both come from dynamic filtering. That feature lets Claude write and run code that trims search results before they reach the context window. It comes with `web_search_20260209` and later versions, on Claude 4.6 and later models and Claude Mythos Preview.

The first catch is the platform. Claude Models on Google Cloud (Google managed) and Microsoft Foundry (hosted on Azure) offer only the basic tool, `web_search_20250305`, so dynamic filtering cannot be had on either one. Platforms also differ in which APIs carry web search. The Claude API, Claude Platform on AWS and Claude Models on Google Cloud (Anthropic managed) provide it in the Messages API and in Managed Agents. For the Google-managed offering and for Microsoft Foundry, whether hosted on Azure or on Anthropic, only the Messages API is listed.

The second catch is data handling. For `/v1/messages` requests that include a `web_search` tool, web search is eligible for zero data retention (ZDR), with restrictions for Covered Models, and it is eligible for HIPAA. The newer versions are the exception: because they use dynamic filtering, `web_search_20260209` and later are by default not eligible for Legacy ZDR, EFS ZDR or HIPAA readiness.

Dynamic filtering has an off switch, which is this property on the tool definition:

```json
"allowed_callers": ["direct"]
```

Before standardizing on one version, check each deployment's platform, then decide whether that deployment should run with dynamic filtering on or off.